A freelance illustrator keeps some savings on Coinbase. Before meeting her bookkeeper, she wants to go over what she holds and which orders she placed in the past, and she would like to ask Claude about them directly instead of copying figures by hand.

The Coinbase plugin, listed in the Claude marketplace on claude.com, fits this need. Its listing describes it as "Read-only Coinbase MCP access to market data, authorized balances and holdings, and order history." That covers three kinds of information: market data, the balances and holdings she has authorized, and the history of her orders. The access is described as read-only, which matches her goal of looking at records.

To get it, she opens the listing at https://claude.com/marketplace/plugins/coinbase-coinbase and selects "Add to Claude," which opens in a new tab.